Same-day access to new features and betas is part of what Anthropic described for AWS customers on May 11, 2026: when a feature or beta goes live on the native Claude API, it ships for them that day. Anthropic said this was the first time AWS customers had the full set of Claude API features. The service that delivers them is the Claude Platform on AWS.